An Anthropic API key alone is not enough to work through Anthropic's Retrieval Augmented Generation (RAG) walkthrough for Claude. The embeddings in that system come from Voyage AI, so a Voyage AI API key is required as well. Having both keys is part of the setup for the Claude Cookbook RAG guide dated July 2, 2024.